**What exactly gets redacted under `TF_LOG_PROVIDER=DEBUG` with the Anthropic Terraform provider, and what doesn't?**

Redaction applies to two things in the logged API requests and responses: the provider's own credentials, and every field that the provider's schema marks as sensitive.

A secret can still appear outside those places. It might sit in a field that the schema doesn't mark as sensitive, or be part of an error message. For example, a token that someone typed into an ordinary field isn't covered by the sensitive-field rule. Check the log for secrets yourself before you share it, whether you attach it to an issue or send it to a teammate.